Model support for cache diagnostics, the Claude API feature that explains prompt cache misses by comparing consecutive requests, spans five families:

- Fable: `claude-fable-5-2`, `claude-fable-5-1`, `claude-fable-5`
- Mythos: `claude-mythos-5-2`, `claude-mythos-5-1`, `claude-mythos-5`, `claude-mythos-preview`
- Opus: `claude-opus-5-6`, `claude-opus-5-5`, `claude-opus-5`, `claude-opus-4-8`, `claude-opus-4-7`, `claude-opus-4-6`, `claude-opus-4-5-20251101`
- Sonnet: `claude-sonnet-5-6`, `claude-sonnet-5-5`, `claude-sonnet-5`, `claude-sonnet-4-6`
- Haiku: `claude-haiku-5-5`, `claude-haiku-4-5-20251001`